Claude's memory tool, a file-based way for Claude to save what it learns, is implemented on the client side, so your own code has to carry out each memory operation and keep the conversation going. In the Claude Cookbook's Python memory notebook, one helper covers the whole cycle: an API call with the tool enabled, execution of the tool uses, further turns until Claude no longer uses tools, and then the final response as its return value. That helper is `run_conversation_loop()` from `demo_helpers.py`, imported like this:

```python
from memory_demo.demo_helpers import run_conversation_loop
```